**Q: We want a person to sign off on some of what our agent does before it goes ahead. Is there a Claude Managed Agents tutorial for that kind of approval step, and what will it teach me?**

Look at `CMA_gate_human_in_the_loop.ipynb` in the anthropics/claude-cookbooks repository. It builds human-in-the-loop expense approval on Claude Managed Agents, Anthropic's hosted runtime for stateful, tool-using agents, using two custom tools named `decide()` and `escalate()`.

The notebook covers three things: the custom-tool round-trip pattern, the `requires_action` idle bounce, and parallel-tool-call dedupe. Because its agent uses custom tools and must handle `requires_action` as well as `end_turn`, the notebook keeps its streaming event loop inline and doesn't rely on the shared `utilities.stream_until_end_turn` helper.